**Choosing the browser that Claude uses in Cowork**

Which browser Claude works in during a Cowork task is the user's choice. Anthropic's changelog mentioned this option when it announced that Cowork has a browser of its own, one that opens in the side panel when a task needs a website. To make the selection, open the Claude desktop app and go to Settings > Cowork.